**Q: Dreams quit running in one of our Managed Agents workspaces right after an admin changed a data setting. Related?**

If the admin turned off Anthropic Human Review, yes. Claude Managed Agents dreams don't run in any workspace where Anthropic Human Review, Anthropic's review of what automated safety monitoring finds, is off. No configuration is exempt, including workspaces on Enterprise Frontier Safeguards, which always have the review off.

Check your sessions too, because turning the review off can stop both new and existing ones. They run only when you use Claude Platform directly, the workspace uses Enterprise Frontier Safeguards for your own organization, and no user profile is attached. A workspace with Anthropic Human Review on avoids these limits.